`ContentBlockParam` and `Model` represent two kinds of class in the Anthropic Java SDK for the Claude API that come with no builder and no `toBuilder()` method. `ContentBlockParam` is a union, so an instance comes from one of its static methods, for example `ContentBlockParam.ofText()`. `Model` is enum-like, so a value normally comes from a constant:

```java
Model model = Model.CLAUDE_OPUS_5_6;
```

For a value that an enum-like class doesn't define as a constant, its `of()` method creates one.